After `external_key.failed`, the Claude Platform organization webhook event (beta) for a refused customer-managed encryption key, a successful Messages API request is not proof that the key works. Requests can keep succeeding for up to 1 hour after a key stops working. If your test request in a workspace succeeds, send it again an hour after the event. A lag exists in the other direction as well: once you fix the key, an error can last a few minutes.